**Q: Apart from sampling and prefill, are there lesser-known request options that Claude Haiku 5.5 refuses?**

Three are easy to miss, and each is a 400. A `fallbacks` list is rejected because Claude Haiku 5.5 has no server-side fallback. A per-message effort change is rejected while thinking is off, so hold effort steady if you send `thinking: {type: "disabled"}`. On the Claude API and Google Cloud, a `tools` entry of type `computer_20250124` is rejected too. Its replacement for computer use is `computer_toolset_20260801`:

```json
{"tools": [{"type": "computer_toolset_20260801"}]}
```